**The Skills View in Claude Tag Analytics**

Anthropic's changelog entry of October 26, 2026, titled "Claude Tag analytics show which skills get used," introduced a new Skills view and marked it as beta. The view concerns the skills that an organization has attached in its Slack channels, and it answers a basic question about them: which ones get used.

Two kinds of information come out of the view. The first is frequency, meaning how often Claude runs each attached skill. The second is absence of use, meaning which attached skills go unused. A skill can be attached in a Slack channel without Claude running it, and the Skills view makes that case visible alongside the skills that Claude does run.

The view presents this in a table named Skill health. The table lists runs, which are the times Claude ran a skill, along with three statuses:

- **Active**
- **Rarely used**
- **Unused**

Reading the table therefore involves two pieces of information. The runs show how often Claude ran a skill in the organization's Slack channels, and the status gives a short label for that level of use. An administrator looking for skills that Claude is not running would look at the Unused status, while one looking for skills with little activity would look at Rarely used.